**The life of a memory in a Claude Managed Agents memory store**

Memory stores, a beta feature of Claude Managed Agents, let an agent carry information from one session to the next. Each item in a store is a memory, which has an ID, a `path` and a `content` body. You can manage memories directly through the API, for instance to seed a store before any session runs or to fix something the agent got wrong.

This Python SDK example walks one memory through creation, reading, editing and deletion, where `store` is an existing memory store:

```python
mem = client.beta.memory_stores.memories.create(
    store.id,
    path="/preferences/formatting.md",
    content="Always use tabs, not spaces.",
)

retrieved = client.beta.memory_stores.memories.retrieve(
    mem.id,
    memory_store_id=store.id,
)
print(retrieved.content)

client.beta.memory_stores.memories.update(
    mem.id,
    memory_store_id=store.id,
    content="Always use 2-space indentation.",
)

client.beta.memory_stores.memories.delete(
    mem.id,
    memory_store_id=store.id,
)
```

The first call maps to `POST /v1/memory_stores/{memory_store_id}/memories` and places new content at the path you give it. The second maps to `GET /v1/memory_stores/{memory_store_id}/memories/{memory_id}`, which returns the full content and always reflects the newest version of the memory.

Editing goes through `POST /v1/memory_stores/{memory_store_id}/memories/{memory_id}`. It addresses the memory by ID and accepts new `content`, a new `path`, or the two together. The example supplies only `content`.

The argument order in these calls differs. `create()` receives the store ID as its positional argument, because no memory ID exists yet. The `retrieve()`, `update()` and `delete()` calls lead with the memory ID and name the store through the `memory_store_id` keyword.